**Decision guide: taking the openshell-policy quickstart toward production**

Anthropic's openshell-policy quickstart (in claude-quickstarts) has two phases for Claude Managed Agents sessions in NVIDIA OpenShell sandboxes. In Discover (staging), a blocked agent may propose a network rule. In Run (production), proposals are off. Both phases are bounded by a ceiling, the signed file that caps what one kind of agent may reach. Five questions come up before adapting it.

**Do you expect a worked production example?** There is none yet. The Run phase reuses the dispatcher, prover and collector from the demo with this setting:

```yaml
proposals: false
```

No demo walks through that phase.

**Which OpenShell release and driver will you use?** Testing covered OpenShell 0.1.2 with its Docker driver and nothing else. The README presents the directory as a reference implementation to be read and adapted.

**Will you rely on `claude` review mode, or on admission's check of web tools, MCP servers and listed agents?** Both have been exercised by tests only. The README says to treat `claude` mode as experimental. The admission tests ran against the SDK's types for the session's resolved agent.

**Does the agent need a secret to do its job?** OpenShell's credential injection is not connected in this quickstart, and the README says that secrets must not go into a sandbox's environment or files.

**Where will the policy owner's signing key be kept?** That key signs ceilings, and the README says it belongs on no machine that runs agents.